**Choosing between both instruction files and CLAUDE.md alone**

A project can hold two markdown instruction files: `CLAUDE.md`, written for Claude, and `AGENTS.md`, written for AI coding agents. To have Claude Code read the two together, or to limit it to `CLAUDE.md`, open `/config` and change the setting named **Project instructions**. Keep two limits in mind. Direct reading of `AGENTS.md` starts with Claude Code v2.1.277, and in sessions where Claude can't read that file, a `CLAUDE.md` has to import it instead.